A university lab's systems administrator sees a startup report saying that certain test connections were not fenced, yet the sandbox on his Windows machine started anyway. He asks why it did not stop.

Anthropic Sandbox Runtime (srt), in its alpha Windows support, probes the network fence during `initialize()`. Part of that probe connects while impersonating the anonymous token and under a deny-only copy of the sandbox token. Those two cases are not fenced, so they are reported rather than refused.

The probe changes when loopback is open, meaning srt was installed with `--allow-loopback`, which permits loopback destinations on every port but one. The connects that must be blocked then go to the one loopback port that stays blocked. One more connect is added, to a loopback listener that the library binds for the probe, and that one must succeed.